# Code review: a Python agent loop with a deadline on the Claude API

The change under review adds an elapsed-time clock to a streaming agent loop. The helper is correct as written:

```python
def add_clock(message, seconds):
    clock, last = f"elapsed {seconds:.0f}s / {TIME_LIMIT}s", message["content"][-1]
    if last["type"] == "tool_result":
        last["content"] += f"\n\n{clock}"
    else:
        message["content"].append({"type": "text", "text": clock})
```

It appends to the content of a trailing `tool_result` block when there is one and otherwise adds a text block. The call site needs work:

```python
for message in history:
    add_clock(message, time.perf_counter() - task_start)
```

**Comment 1: stamp one message.** This edits the whole history before every request, so the prefix stored by prompt caching no longer matches. Stamp the newest user message and leave earlier clocks untouched:

```python
task_start = time.perf_counter()
while True:
    add_clock(history[-1], time.perf_counter() - task_start)  # the newest message only
    ...
```

**Comment 2: add a timeout.** The loop relies on the clock alone. The model may not respect the clock, so the limit also needs a timeout enforced by our code.

**Comment 3: start tools earlier.** The loop waits for the complete reply before running any tool. In a streamed reply, tool calls arrive one after another, and each finishes streaming before the reply does. Our replies often carry several tool calls, which is the case where starting each tool as soon as its call arrives is recommended.

**Comment 4: be careful with partial input.** The description proposes fine-grained tool streaming as a follow-up. That feature goes a step further and streams each tool's input as it is written. The input may not be valid JSON until it is complete, so the follow-up shouldn't assume that a partial input parses.